**Exercise: reproduce a bug without editing the shared agent**

*Setting.* In Claude Managed Agents (beta, header `anthropic-beta: managed-agents-2026-04-01`), several teams share `agent_def456`. You need one session based on version 4 of that agent, running `claude-opus-5-6` with a debugging system prompt, against the commit where a bug was reported. Write the CreateSession body.

*Solution.*

```json
{
  "agent": {
    "type": "agent_with_overrides",
    "id": "agent_def456",
    "version": 4,
    "model": { "id": "claude-opus-5-6" },
    "system": "Reproduce the reported bug and explain its cause."
  },
  "environment_id": "env_abc123",
  "resources": [
    {
      "type": "github_repository",
      "url": "https://github.com/owner/repo",
      "authorization_token": "ghp_...",
      "checkout": { "type": "commit", "sha": "..." }
    }
  ]
}
```

*Why this `agent` shape.* Three shapes exist, on CreateSession and CreateDeployment alike. The plain string means the latest version, and `{type: "agent", id, version}` fixes a version. Neither changes any settings. Because `model`, `system`, `tools`, `mcp_servers` and `skills` are agent fields with no place at the top level of a session body, only `agent_with_overrides` can alter them for a single session.

*Why this `checkout`.* The `commit` form pins an exact revision. The form `{type: "branch", name: "..."}` selects a branch, and omitting `checkout` uses the default branch.

*Follow-up: what did the `model` override drop?* Two things. With no `effort` in the override, the session runs at the default effort level of `claude-opus-5-6`, and the agent's own `effort` is not carried over. With no `inference_geo`, any pin on the agent is cleared for this session. To keep either setting, add it to the `model` object, where it is applied.